**Fields of `BetaManagedAgentsCredential`**

`BetaManagedAgentsCredential` is the Claude API's beta Managed Agents object for a credential stored in a vault. In addition to `type`, `id` and `auth`, it carries these fields:

- `vault_id`: the identifier of the vault that the credential belongs to.
- `created_at` and `updated_at`: timestamps in RFC 3339 format.
- `metadata`: a map of arbitrary key-value strings attached to the credential.
- `display_name`: an optional, nullable human-readable name.
- `archived_at`: the time the credential was archived, or null when it is not archived.